A draft config for a laundromat chain's machine-status agent contains one permitted range, the one for a newly added payments lookup server. The developer left it at that, reasoning that the built-in private ranges would stay in force.

```yaml
upstream:
  allowed_ips:
    - 203.0.113.16/28
```

They would not. In MCP tunnels on Claude Platform (research preview), `upstream.allowed_ips` overrides the proxy's default allowlist. As drafted, `10.0.0.0/8`, `172.16.0.0/12` and `192.168.0.0/16` are all dropped, and the proxy would no longer dial the chain's other upstream MCP servers (the internal tool servers). Every private range that is still in use must be written out. The washers' status server sits at `172.20.0.9`, so the corrected list in `config/mcp-proxy.yaml` is:

```yaml
upstream:
  allowed_ips:
    - 203.0.113.16/28
    - 172.16.0.0/12
```